`CLAUDE_CODE_DISABLE_NONESSENTIAL_TRAFFIC=1` stops Claude Code's nonessential background requests outside an organization's LLM gateway proxy, but it leaves two on. The WebFetch tool's domain safety check still calls `api.anthropic.com`. If your network blocks that host, turn the check off separately with `skipWebFetchPreflight: true` in settings. Claude Code also still adds the official plugin marketplace the first time you start an interactive terminal session, and that request has its own control.